**Reading "k of N reps passed"**

A result written as "2 of 3 reps passed" means one eval prompt was run three times against a Claude-powered app and succeeded twice. This "k of N reps passed" format replaces a lone pass or fail whenever prompts are repeated. Repeating helps because the same prompt can yield different model outputs on different runs, and more samples give a tighter estimate. Small sets benefit particularly, as do runs with spare budget. The setting that controls N is called reps per prompt.